After a PHP application sends a request to the Claude API, it needs to get at what Claude wrote back. With the Anthropic SDK for PHP, the call `$client->messages->create()` returns a message object, which can be stored in a variable such as `$message`. The reply is on that object, and this line prints it:

```php
var_dump($message->content);
```

The property to read for Claude's answer is named `content`.